A record label's internal search box lowercases whatever people type before passing it along. Someone looks up Claude spend for the imprint tagged `Jazz`, the tool sends `jazz`, and the result is empty although the tagged projects were busy all month.

The lowercasing is the bug. Project tag values in Usage and Cost Analytics API filters (beta, header `analytics-usage-cost-2026-08-24`) are case-sensitive, so `jazz` doesn't match `Jazz` and the filter returns no rows. The fix is to send the value with its case intact, for instance by offering a list of exact values instead of normalizing free text. If the case is right and the response is still empty, the developer checks the tag key: a value on a key that the organization hasn't created matches nothing either.